**If I save a change in my editor after Claude has read the file, does Claude Code have to re-read it before its next edit?**

Not always. Claude Code's Edit tool, which swaps `old_string` for `new_string`, can still edit a file that changed on disk since Claude's last read. That works when `old_string` matches the current content exactly and unambiguously, and Claude Code can read the file without prompting you. The match runs against the file's current content, which keeps this safe. The result also notes that the file carries other changes, so Claude re-reads it before edits that depend on surrounding content.

In any other case Claude reads the file again first, for example when `old_string` is stale or matches more than once without `replace_all`.